**Decision guide: does the CodSpeed plugin match your task?**

A developer browsing the Claude marketplace can check the CodSpeed plugin against a task by asking three questions. Each answer below rests on what the plugin's own listing claims.

**1. Is the task about performance?**
Performance testing is the plugin's stated subject. Its listing, at claude.com/marketplace/plugins/codspeed, shows it as made by CodSpeed and opens with the sentence "CodSpeed is the all-in-one performance testing toolkit." A developer trying to learn why some code runs slowly is working in the area that this sentence describes.

**2. Is the evidence you want among the kinds the listing names?**
The listing invites users to "dive into benchmarking results, flamegraphs, and performance comparisons." Benchmarking results record how code performed when measured. A flamegraph shows visually where running time goes inside a program. A performance comparison places measurements side by side. If the investigation calls for any of these three, it matches the listing's description.

**3. Do you want Claude to work with the profiling data?**
Profiling is the detailed measurement of a running program. The listing says that the plugin hands Claude granular profiling context so that Claude can pinpoint bottlenecks, the spots that limit performance, and iterate on performance autonomously. The channel that it names for this is the CodSpeed MCP server, where MCP is the Model Context Protocol for connecting models to outside tools and data.

A task that draws a yes on all three questions lines up with each part of the CodSpeed listing: a performance testing toolkit, three kinds of results to explore, and profiling context delivered to Claude through the CodSpeed MCP server.